Settings such as `allowed_hosts` or `allow_package_managers` belong to an environment's `networking` block, and one kind of Claude Managed Agents (beta) environment does not use that block at all. It is the kind where `bash`, file operations and code execute in your own container, connected through a worker that polls outbound, and where outbound traffic is yours to govern. That environment has `config: {type: "self_hosted"}`.